A working-hours rule that must refuse a prompt on the spot and a review of last week's chats differ mainly in when the work happens. The first needs a decision before the request reaches Claude, which is the role of Inference hooks: a Claude Enterprise feature in which an AI security server, run by the organization or its security vendor, returns allow or deny ahead of inference. The second looks backward at completed activity, so it belongs to the Compliance API, which retrieves data for audit and export after the fact.